**`upstream.tls.include_system_cas`: when to turn it on**

`upstream.tls.include_system_cas` is a proxy setting of a Claude Enterprise MCP tunnel. Set it to `true` when a route's internal URL uses `https://` and the server's certificate authority (CA) is either public or one that you added to the proxy's image. In `config/mcp-proxy.yaml` on Docker Compose it is written as nested keys:

```yaml
upstream:
  tls:
    include_system_cas: true
```

In chart values, the same block sits under `gateway.config`. Reuse the `upstream` key if one exists.